**Zoom Virtual Agent iOS samples: the message handler constants already use updated names, correct?**

No. The Virtual Agent iOS reference map in the partner-built Zoom plugin, part of Anthropic's knowledge-work-plugins GitHub repository, reports the opposite. Its wording is: "Message handler constants in sample code still use legacy naming." The constants for message handlers in the Zoom Virtual Agent iOS samples therefore carry older names. The map records this under its observed sample patterns, so it describes what the plugin saw in the sample code. It does not list the individual constants or give newer names for them.